Evaluation and production agents should run in the same place, one where the harness is pinned and containerized and a network policy with resource limits applies. At most enterprises, that policy routes outbound traffic through the company's egress proxy, so every host the agent calls must be allowed there. Anthropic's December 14, 2026 article "Don't let infrastructure slow down your agent build" calls this component the agent runtime and names Claude Managed Agents as one option for a team that would rather not build its own.